**Bringing a plugin from a `.zip` file, or having Claude build one**

A Claude for Government user who holds a plugin as a `.zip` file, or who wants Claude to create a new plugin, needs administrators to permit adding personal plugins. The result lives on one device only, the one where it was uploaded or created. Claude Desktop warns with a notice to install trusted plugins only, because uploads are outside Anthropic's control. With permission in place, both routes start by going to **Plugins** and clicking **Add**.